Critical and High are the top two levels in the severity calibration of vendor-agreement-review, a skill in Anthropic's commercial-legal plugin. 🔴 Critical means "Don't sign without fixing" and covers a deal-breaker or a term on the "never accept" list in the team's playbook. 🟠 High means pushing strongly and escalating if the vendor won't move. It applies to a term outside the playbook's stated fallback range, the concessions the team has said it can accept.